It's the end of a campaign, and Leila has two jobs left: check a freelancer's blog post for tone and messaging, and tell her director how the campaign went and what to do next.

Claude's Marketing plugin includes a skill for each. A skill is a repeatable set of steps written down for Claude, and once the plugin is added, Leila runs one in any chat by typing `/` and its name.

- `/brand-review` reviews content against the brand voice, style guide and messaging pillars. It suits the freelancer's post.
- `/performance-report` builds a marketing performance report with key metrics, trend analysis, wins and misses, and prioritized recommendations. It suits the director's question.

As with any result from Claude, she should read and evaluate both outputs before she uses or shares them.